The docstring of `run_bash` carries a warning worth reading before running Anthropic's orchestration mode example, a Python SDK program for the Claude API in which `claude-opus-5-6` fans work out to parallel subagents:

```python
def run_bash(command: str) -> tuple[str, bool]:
    """Run a shell command and return (output, is_error). No sandbox: example code only."""
```

This function is the local handler behind the bash tool. It places no sandbox around what it executes, so each command that the model requests gets exactly the permissions of the process that started the program.